While writing a typed HTTP wrapper for her team, Amara reaches the call that replaces a repository credential on an agent session. She needs to decide which headers the wrapper should expose and whether callers must supply them.

For Update Session Resource, the beta Managed Agents endpoint of the Claude API at `POST /v1/sessions/{session_id}/resources/{resource_id}`, three headers are listed, and all three are optional:

- `anthropic-version`, a string
- `anthropic-beta`, an array of `AnthropicBeta` values
- `anthropic-workspace-id`, a string

Amara can model the first and third as optional strings and the second as an optional list. The example requests do fill in the first two, with `anthropic-version: 2026-10-21` and `anthropic-beta: managed-agents-2026-04-01`. The Claude Platform on AWS example also sets `anthropic-workspace-id`. The endpoint's token rotation currently applies only to `github_repository` resources.